**I assumed the Unwrap plugin for Claude just fetches individual customer comments as they stand today. Is that all it does?**

No, Unwrap's listing in the Claude marketplace describes more than that. It names three things that users can do. They can pull in customer feedback themes as well as anecdotes, so the material isn't limited to single comments. They can filter by metadata to narrow what they look at. And they can analyze trends with issues over time, which goes beyond a snapshot of the present. The listing's wording is: "Pull in customer feedback themes and anecdotes, filter by metadata and analyze trends with issues over time."